To keep things minimal, the developer of a board-game rules assistant trimmed its Okta token request to the grant type and the credentials. Okta refuses it, so the backend has nothing to exchange for Claude API access through Workload Identity Federation.

The missing piece is a scope, a named permission that the request asks for. Okta rejects `client_credentials` requests that include no granted scope. The custom authorization server needs at least one scope that the service app can request, for example `anthropic.access`, along with an access policy rule permitting it. The Python request then names that scope:

```python
response = httpx2.post(
    f"{os.environ['OKTA_ISSUER']}/v1/token",
    data={
        "grant_type": "client_credentials",
        "scope": "anthropic.access",
        "client_assertion_type": "urn:ietf:params:oauth:client-assertion-type:jwt-bearer",
        "client_assertion": build_signed_client_assertion(),
    },
)
```

Here `build_signed_client_assertion()` is the developer's own function, which signs a JWT with the Okta app's private key.